A research agent's conversations grow long, and its developer wants to save input tokens by deleting old material from the message history in client code before each Claude API call. Recipes for this kind of pruning appear in Anthropic's cost guide and cookbook, and the developer is about to copy one.

One check comes first. The Preserved thinking page governs which conversation history edits are valid on the Claude API. The client-side prune recipes in the cost guide and the cookbook do not account for it, so appearing in either place does not establish that an edit is valid.

The developer should list each edit that the recipe makes to the history, compare it with the Preserved thinking page, and keep only the edits that the page permits. Where a recipe and that page disagree, the Preserved thinking page decides.